An IT administrator has tested one model version against her company's internal tooling and wants developers to stay on it. Her worry is that a newer release could become usable in Claude Code before her team has evaluated it.

Claude Code 2.1.283 (September 25, 2026) added a managed setting for this, `availableModelsMatch`. It controls how entries in the `availableModels` list of permitted models are matched. When it is set to `"exact"`, each entry allows only the model version it names, so new releases stay blocked until someone lists them.

She sets this in her organization's managed settings:

```json
"availableModelsMatch": "exact"
```

After her team finishes testing a new model version, she adds that version to `availableModels`. Until then, it stays blocked.